**Connect storage dialog: Amazon S3 bucket details**

The **Connect storage** dialog in the Claude Console registers a bucket for customer-owned storage, the part of Enterprise Frontier Safeguards (EFS, in beta) that keeps a workspace's Sealed Safety Data in your own cloud account. For an AWS bucket, select **Amazon S3** as the provider and click **Continue**. The dialog then asks for the AWS account ID and AWS region where you'll create the bucket, and for a **New bucket name**. That name can't be the name of a bucket that you already own.